**`Not published: Claude sent the same content again after a newer version of the artifact turned it away`**

In Claude Code, this red line under an Artifact tool call means a repeated publish was stopped. A second wording has the same meaning: `Not published: Claude sent its changes again over the same file after a newer version of the artifact turned them away`. The artifact wasn't updated, and nothing was written to the file Claude publishes from. You only need to step in if Claude stops without publishing.